At least 30 days separate the announcement of a planned new Access Transparency log key from the first checkpoint it signs. When the change is a planned rotation, a verifier of this beta log can also see the incoming key through the Compliance API in that window, inside `log_keys` from `GET /v1/compliance/transparency_log/keys`. The notice itself appears outside the API, in the "Published key fingerprints" table of Anthropic's documentation.